A support engineer at a weather-data vendor writes to a ski-resort operator: "Your requests have a meaningless string in the `key` field." The resort's snow-report agent runs on Claude Managed Agents, and its developer had recently turned off body substitution, expecting the field to be cleaned out.

The vendor key is an `environment_variable` vault credential. Inside the sandbox it is an opaque placeholder, and `injection_location` says which request parts have that placeholder replaced with the real secret at egress:

```json
"injection_location": { "header": true, "body": false }
```

Disabling a location doesn't remove anything from it. A placeholder there is neither substituted nor stripped, so the third party receives the literal opaque string. The vendor is seeing the placeholder, not the secret. To stop sending it, change the agent's script so that it leaves the value out of the body. If the vendor needs the key in the body, enable `body` again.